# Comparing the endpoints and responses of the Snowflake SQL API v2

The snowflake-api skill in Anthropic's claude-tag-plugins repository lists three endpoints as the entire surface of the Snowflake SQL API v2. In the paths below, `{handle}` is the `statementHandle` that identifies a submitted statement.

| Endpoint | Purpose | Query parameters |
|---|---|---|
| `POST /api/v2/statements` | Submit a statement | `requestId`, `retry`, `async`, `nullable` |
| `GET /api/v2/statements/{handle}` | Poll status or fetch results | `partition` (0-indexed, omitted for 0), `requestId` |
| `POST /api/v2/statements/{handle}/cancel` | Cancel, best-effort | `requestId` |

The first endpoint also carries administrative work. Catalog browsing, warehouse management and user management are performed with `SHOW`, `DESCRIBE`, `INFORMATION_SCHEMA` and `ACCOUNT_USAGE` queries.

The GET and the cancel call differ in how much their status codes reveal. The GET distinguishes four situations:

| Status | Meaning |
|---|---|
| `200` | Data is returned |
| `202` | The statement is still running |
| `422` | The statement failed |
| `404` | The handle is unknown or expired |

The cancel call returns `200` in either case, whether or not the cancellation took effect.

Response bodies differ as well. A `422` keeps the envelope of a successful response but has no `data`, its `code`, `sqlState` and `message` fields describe the error, and `resultSetMetaData` may be missing. A `202` is recognizable by `code: "333334"` and includes `statementStatusUrl`, `statementHandle` and a message along the lines of "Asynchronous execution in progress."